Kenji maintains a shared HTTP wrapper for his company's internal tools. A colleague asks him to add a call that fetches the threads of a Claude Managed Agents session, and he needs to know which headers the wrapper should let through.

The beta List Session Threads endpoint (`GET /v1/sessions/{session_id}/threads`) accepts three headers, each marked optional. `anthropic-version` is a string, `anthropic-beta` is an array of `AnthropicBeta` values, and `anthropic-workspace-id` is a string. Anthropic's example requests for the Claude API, Claude Platform on AWS and Google Cloud (Anthropic managed) all send the same two values:

```bash
-H 'anthropic-version: 2026-10-21' \
-H 'anthropic-beta: managed-agents-2026-04-01'
```

Of those three examples, only the Claude Platform on AWS request also sends `anthropic-workspace-id`. Kenji sets the two shared values as defaults and lets callers supply the workspace header.